**Whose move is it? Stalled-looking sessions in Claude Managed Agents (beta)**

A session with dynamic workflow runs (multi-piece jobs the agent starts) sometimes goes quiet after a run ends, before the agent has responded to the *ending notice*, the server's message telling it the run is over. Each case below names who has to act.

**The session is paused at its budget, and a run has just ended.** *Your move.* The agent's turn on the notice is held until you raise the budget or remove it. Budget amounts are in cents, so "500" is $5.

**An outcome is defined, but no evaluation has begun.** *The run's move.* Evaluation cannot start while a run is running. The agent's turn on the ending notice is able to start it.

**The idle says `retries_exhausted`.** *Undecided at first.* The agent abandoned an error, possibly before reading a notice, possibly after; the event does not tell you, and it never means done. A spontaneous return to `running` shows the agent handling a notice, so wait for the following idle. If no such return comes, the turn failed and the move is yours: send a `user.message` to resume the agent, or take each run's result from its `workflow_run.status_ended`.

**You interrupted the session, and a run had ended since the last idle that counted toward completion.** *Your move.* Ignore idles until you have sent a `user.message` or `user.define_outcome`; only a later idle counts.

**Some other request of yours caused the idle, and a run had ended in that span.** *The agent's move.* Wait for the next idle.

**Your request caused the idle, but no run ended in that span.** Evaluate it as you would any idle.